**Q: New to this. My server uses pre-2026-07-28 MCP. How do I get its logs to show up in the MCP Inspector?**

In legacy MCP, meaning the protocol before the 2026-07-28 revision, logging is scoped to the session. The client sends `logging/setLevel` once, and from then until the session ends the server emits `notifications/message` for anything at or above that level.

On a legacy connection, the MCP Inspector's **Logs** tab has a **Set Active Level** selector and a **Set** button. Choose a level, click Set, and later server logs stream into the panel. To try it locally, build the Inspector repository's test servers and run this from the repo root:

```bash
node test-servers/build/server-composable.js --config test-servers/configs/logging-legacy-http.json
```